**Anthropic as data processor for Claude platforms**

Anthropic is the data processor on four platforms: the Claude API (`api.anthropic.com`), Claude Platform on AWS, Claude Models on Google Cloud (Anthropic managed), and Claude in Microsoft Foundry. Two other platforms work differently. On Amazon Bedrock and on Claude Models on Google Cloud (Google managed), the cloud provider holds the data processor role. Developers using either of those two should read the provider's own data retention and compliance documentation to find the equivalent controls.